**What goes into a good spawn prompt?**

*Is "review auth for security" enough for a Claude Code teammate? The lead already knows our setup.*

Add more. In an agent team (experimental, off by default), teammates load CLAUDE.md, MCP servers, and skills, but nothing from the lead session's conversation history. Spell out the path, focus areas, relevant facts, and expected output:

```text
Spawn a security reviewer teammate with the prompt: "Review the authentication module
at src/auth/ for security vulnerabilities. Focus on token handling, session
management, and input validation. The app uses JWT tokens stored in
httpOnly cookies. Report any issues with severity ratings."
```

A detail like the JWT storage wouldn't carry over if you had only mentioned it to the lead.